Getting from existing code to a unit test suite takes five steps in one sample agent prompt for Claude Code plugins. First the agent reads the target code. It then identifies testable units, meaning functions, classes and methods, and designs test cases with inputs, expected outputs and edge cases. The fourth step is generating tests that follow project patterns, and the fifth is adding assertions and error cases. This sequence belongs to the system prompt of `test-generator`, the test generation example in the AI-Assisted Agent Generation Template of the plugin-dev plugin (anthropics/claude-plugins-official).